**I'd like to start an agent session and walk away from it, but I'm nervous about what it might cost. Has Anthropic added anything for that?**

Yes. On August 7, 2026, Anthropic announced spend limits for sessions in Claude Managed Agents, a feature for API accounts. The limit is called a budget, and it lets a developer leave a session running without an open-ended bill. You set the budget on the session, and it acts as a hard cap on that session's spend, measured at list rates. When the session's spend reaches the cap, the session pauses instead of starting new model requests. The same announcement also covered advisors, the `inference_geo` setting and skill discovery in mounted repositories.